**Threshold compaction's summarizer**

Threshold compaction is a form of server-side compaction in the Claude API, and two details describe how it writes its summary on models with preserved thinking (those whose thinking blocks are tied to the conversation that produced them, such as Claude Opus 5.5). The writer is the model named in the request. Its input depends on `instructions`, the parameter for a custom summarization prompt: when custom `instructions` are given, the summary is made without the earlier thinking.